Single sign-on went live across an interior-design firm's internal site, and every unauthenticated request now gets a `302` to the login page. The path that receives Anthropic's alerts sits on that site. No alerts have come since, and no notice either.

Organization webhooks (beta, Claude API) treat a redirect as grounds for switching off: Anthropic disables an endpoint that returns a `3xx`. Two other causes have the same effect, namely a URL that resolves to a non-public IP address and deliveries that keep failing. Anthropic sends no notification when it disables an endpoint, drops an event, or skips an event for a disabled endpoint.

Read the endpoint with `GET /v1/organizations/webhooks/{webhook_endpoint_id}` and the `anthropic-beta: webhooks-2026-10-07` header, and look at `state` and `disabled_reason`. Exempt the path from the login redirect, update the endpoint with `"state": "enabled"`, and catch up, because skipped events aren't sent later.